Each user in a third-party (3P) Claude Desktop deployment gets 10 GB for Cowork's working files unless an administrator picks another size, up to 100 GB. Enlarging the disk doesn't discard existing files, and the growth takes place at the next start if 5 GB is free on the computer. The key for this, introduced in v19.9903.0 on 2026-12-10, is `coworkVmDiskSizeGB`.